**Q: macOS 15, Claude Desktop. Want Claude to take over the screen instead of running in the background. Where's the setting?**

Open Settings > Capabilities in Claude Desktop and find the Computer use section. If that section isn't there, look in Settings > System, under This computer. Then set **How Claude uses the apps you allow** to **"Full control."** With that choice, Claude takes over the screen while it works. The change is needed because on macOS 15 or later, computer use (the feature that lets Claude click and type in your apps) works in background windows by default and doesn't take over your pointer or keyboard. Computer use is in beta for Pro, Max, and Ultra plans, in Claude Cowork and Claude Code.